**Q: Need roughly 250K tokens in a single response from Claude Sonnet 4.6. Possible?**

Yes, but not with a synchronous call. On the synchronous Messages API, Claude Sonnet 4.6 has a max output of 128K tokens. Going beyond that takes two things together:

1. Submit the request through the Message Batches API.
2. Include the beta header `output-300k-2026-03-24`.

With both in place, Claude Sonnet 4.6 supports up to 300K output tokens, which leaves room for your 250K. The higher limit is a beta capability tied to batches, so your synchronous requests keep the 128K ceiling. Batch API requests are also billed at a 50% discount on input and output.